**The `askUserQuestionTimeout` timer: countdown, restart, and focus**

`askUserQuestionTimeout`, shown in Claude Code's `/config` as **Question auto-continue timeout**, starts a timer on unanswered `AskUserQuestion` multiple-choice questions and closes the dialog when it ends. For the last 20 seconds you see a countdown. Pressing any key restarts the timer. While your terminal reports that its window is focused, the timer doesn't count down at all. No timer closes a question asked in a background session, in screen reader mode, or while Remote Control is connected.